**Support ticket: "Which Bedrock option gives my models thinking between tool calls?"**

*Customer:* We call the Claude Messages API from AWS. Our router uses Claude Sonnet 5.6, Claude Mythos 5 and Claude Haiku 4.5. Can a single Bedrock platform give all three interleaved thinking?

*Reply:* It can't, and the reasons differ by model. Interleaved thinking is the reasoning Claude does after a tool result and before its next step.

Claude Sonnet 5.6 has it on Amazon Bedrock (bedrock-runtime) only. The same goes for Claude Fable 5.2, Mythos 5.2, Opus 5.6, Opus 4.6 and Sonnet 4.6, plus the Claude Opus 4.5 beta. Claude Mythos 5 is the reverse case: plain Amazon Bedrock lists it and bedrock-runtime doesn't.

To stay on one platform, or to move freely between the two, choose from the ten models that both list as available: Claude Fable 5.1, Fable 5, Mythos 5.1, Opus 5.5, Opus 5, Opus 4.8, Opus 4.7, Sonnet 5.5, Sonnet 5 and Haiku 5.5.

Claude Haiku 4.5 appears on both, but in beta. It interleaves only when the request uses extended thinking, which is deprecated, and carries the `interleaved-thinking-2025-05-14` beta header. Claude Opus 4.5 has the identical requirement. Claude Haiku 5.5 has the feature as available on both Bedrock platforms, and the same Haiku split applies on the Claude API, Claude Platform on AWS and Claude Models on Google Cloud (Anthropic managed).

*Customer:* What about running this through Managed Agents?

*Reply:* Neither Bedrock platform lists Managed Agents for interleaved thinking. On both, plan on the Messages API.